**What to type to add the official plugin marketplace**

Adding a marketplace (a catalog that Claude Code installs plugins from) requires a source that says where it is hosted. A lone name like `claude-plugins-official` or a lone hostname like `marketplace.anthropic.com` fits none of the accepted forms, so Claude Code replies `Invalid marketplace source format` or `That isn't a marketplace source`. Two sources do add the official marketplace. One is the clone URL, used as `/plugin marketplace add https://github.com/anthropics/claude-plugins-official.git`. The other is the shorthand `anthropics/claude-plugins-official`.